Hobby woodworkers ask a project-planning app a question, go make a cut, and come back to a conversation whose cached context has expired. The developer wonders about pinging the API while they are away.

Such a ping is a keep-alive request: a request sent during a pause to refresh the 5-minute prompt cache, as an alternative to the 1-hour cache duration. Anthropic's cost measurements sent keep-alives with `max_tokens: 1`.

Whether they pay depends on the model:

- On Claude Sonnet 5 and Claude Opus 5, use the 1-hour duration rather than keep-alive requests.
- On Claude Opus 5.5, keep-alives cost less than the 1-hour setting with 5% and 10% of turns paused, but more when a pause of 6 minutes or longer came before every turn.

If the woodworkers leave after nearly every answer, the 1-hour duration fits on all three models.